**Q: Registering a customer's bucket for Enterprise Frontier Safeguards fails with `grant_required` when I include their user profile ID. Can I drop the ID and resubmit to get unblocked?**

Don't do that. A retry without the user profile ID is specifically what to avoid here. On Claude Platform, `grant_required` can come up when a platform that offers Enterprise Frontier Safeguards (EFS) registers a customer's bucket with that customer's user profile ID, which is the situation you're in.

The fix is to contact your Anthropic account team. Take the `grant_required` error to them, and leave the user profile ID in the registration.